Among the resources that Anthropic provides for Claude developers, Courses is the one built as lessons. It lives at https://academy.claude.com/courses and teaches building with Claude step by step. It sits alongside resources of other kinds: the Claude Cookbook supplies code samples and implementations, and the use case guides supply in-depth production guides. Courses adds a lesson format to that set.